To make slipping or overdue tasks stand out in a tracker that Claude has built, a user can tell Claude in chat to add color-coded status labels to them. Follow-up requests like this can alter both the tracker and the way it functions. They work because the tracker is an artifact, a chat-created item in Claude that the user can keep changing through further messages.